The cheapest flat plan looks attractive on paper to an IT procurement manager at a game studio, but he worries that his heaviest users would run out of capacity on it.

Price is only part of the subscription-versus-pay-as-you-go analysis in the Claude Code ROI guide, published in Anthropic's claude-code-monitoring-guide repository. To determine capacity needs, its pseudocode also reads `claude_code.token.usage`, the Claude Code metric for token consumption by type (input, output, cache). It computes average tokens per user per month and counts the users who would exceed the Claude Pro tier limit:

```
avgTokensPerUserPerMonth = sum(claude_code.token.usage) by (user.account_uuid) / activeUsers
usersExceedingProTier = count(users where avgTokensPerUserPerMonth > proTierLimit)
```

Here `activeUsers` is the number of distinct `user.account_uuid` values with `claude_code.session.count > 0`. The count shows whether users would hit subscription limits given their usage patterns.